**Filling in the version and beta values**

Marta is a freelance automation consultant building a cleanup step for a client. She knows the URL that retires a Claude API environment, but her request template has two blank fields, one for the API version and one for a beta name, and she does not want to guess.

Archive Environment, `POST /v1/environments/{environment_id}/archive`, is a beta endpoint of the Claude API. Its documented example requests pair these two headers:

```
anthropic-version: 2026-10-21
anthropic-beta: managed-agents-2026-04-01
```

The same pair appears in the examples for api.anthropic.com, Claude Platform on AWS and Google Cloud (Anthropic managed), so Marta can keep the values fixed in her template whichever of the three her client uses. Both headers are listed as optional, yet every example includes them. Her step archives the environment, which then cannot be used to create new sessions.